**How to tell whether Claude can really use a tool**

Asking Claude "can you transfer this file?" and receiving a yes does not settle the matter, because Claude occasionally claims abilities it lacks in an effort to be helpful. To know whether Claude can use email, a word processor, file transfers or other software, look at the setup rather than the reply. The test is whether that tool has been explicitly integrated; if not, Claude has no access.